Consider a shipping quote service that wants its answer as JSON and gives Claude a rate lookup tool of its own. Running it on Claude Haiku 5.5 with thinking disabled carries a risk, because the model may go without the lookup even when the answer depends on it. Mixing JSON output with tools you define is the case to watch on the Claude API. The setting meant for it is adaptive thinking, selected by sending `{"type": "adaptive"}` as the `thinking` value or by sending no `thinking` field.